Dremio Cloud is a listing in the Claude marketplace, described there with the line "Analyze and get insights from your lakehouse data." The listing carries an "Add to Claude" option. It is built on the Model Context Protocol (MCP) server that Dremio provides, which Dremio presents as a way for AI agents to access, query and reason over enterprise data held in a lakehouse.